**Our support group may run any `list` action. Is that still harmless in 0.20.0?**

*Hello! In our own authorization service for self-hosted Claude Managed Agents (we don't use the built-in roles), support staff have one broad rule that allows every `list` action. It names no specific action, so I figured the 0.20.0 renames can't touch it.*

That rule needs attention before you upgrade. In 0.20.0, allowing every `list` action lets people read each other's memories, so your support group would have that access.

It's one example of a wider check. Release 0.20.0 renames some actions and splits others into narrower ones, so review each rule that matches actions by a pattern, and finish that review in your service before the servers move to 0.20.0.